A pumpkin farm is busy for six weeks a year. Its developer wants to leave the balance from the owner's Claude Ultra plan untouched all summer, then spend the pile on a visitor Q&A bot in October.

No pile will form. The Claude API credits included with Max, Ultra, and Team plans arrive each billing cycle, shortly after the plan payment is processed. Whatever is unused expires at the end of that cycle and doesn't roll over. Paying annually doesn't change the outcome, because on annual plans the credits arrive monthly and expire monthly.

A better schedule spends each summer cycle's $200 USD on building and testing the bot. If October needs more than one cycle's credit, the developer can purchase credits on the Console's Billing page, which also shows the current expiry date under **Promotional credits**.